No runner work is needed to preview an SVG that a Claude app wrote directly into its reply during a hill-climbing eval with the claude-api skill. As long as the markup sits in a fenced block labelled `svg`, `html` or `json` inside the assistant turn's `content`, the full report viewer can display it on request. This holds only for turns without `attachments`, since attaching an artifact to a turn switches the feature off for that turn. The control that appears on the block is the "> Render" toggle.